**Can a stray `manifest.json` make Claude Code skills stop loading?**

*I assumed Claude Code ignores any file in `~/.claude/skills/` that isn't a `SKILL.md`. But I had a `manifest.json` in there, and the skills named in it stopped working. Coincidence?*

Probably not, if you were running a version earlier than v2.1.280. In those versions of Claude Code, a file named `manifest.json` sitting in `~/.claude/skills/` was not ignored. It caused Claude Code to move the skill folders that the file listed into a timestamped folder under `~/.claude/skills/.trash/`, and those skills no longer loaded.

Check that trash directory for your missing folders. Moving a skill's folder from the timestamped folder back to `~/.claude/skills/` restores it, as long as you do so before Claude Code deletes it.